**Questions and answers: what a state's Medicaid index leaves out**

The answers below reflect `state-policy/STATES.md`, the state Medicaid policy checklist kept by the fraud-detection skill in Anthropic's anthropics/healthcare repository. The notes on access refer to curl, the command-line download tool.

**Do California's Medi-Cal manuals handle pharmacy?**
The checklist says pharmacy is carved out to Medi-Cal Rx. The manuals cover 26 communities and publish per-section PDFs at `/file/manual?fn=<slug>.pdf`, and curl gets 403 (request refused) errors.

**Where are HCBS (home and community-based services) documents missing?**
In Illinois, HCBS waivers are absent from the HFS Chapter-200 index, which lists per-specialty handbook PDFs from A-200 to T-200. In Washington, HCBS and personal care belong to DSHS, not HCA, and NEMT (non-emergency medical transportation) is brokered. HCA's Apple Health billing guides appear on one accordion index of 176 dated PDFs.

**Does Arizona have a lab chapter?**
It has no standalone one. The AHCCCS FFS Provider Billing Manual consists of 29 per-chapter PDFs, and the AMPM serves as its coverage-policy companion.

**What does Tennessee's TennCare publish?**
TennCare, a fully managed-care program, posts about 47 short policy PDFs that curl can fetch. Its Rules chapter 1200-13 on tnsosfiles (S3) answers with 403 errors, and 4 legacy TCMIS manuals are behind an ASP dropdown.

**How do Texas and Florida compare with Illinois?**
All three are reachable with curl and require no login. Texas releases the TMPPM on tmhp.com as monthly per-chapter PDFs, and Florida's AHCA publishes about 80 per-service PDFs of its 59G-4 coverage policies.